Between the first token and the final token of a Claude API response, output is delivered at a rate that can be measured. A developer working out that rate should count thinking tokens along with the text, since both are included. In the approximate task-time equation, output tokens are divided by this rate, so a higher rate shortens the time needed for the same output. The rate is called output speed and is given in tokens per second (OTPS).